**Q: Half my week is spent in a vendor portal and an internal dashboard, and neither has a Claude connector. Does that rule them out for Cowork?**

It doesn't. For web tools that lack a connector (the link through which you connect an app to Claude), Claude Cowork works in your browser through Claude in Chrome. Claude in Chrome reads the page itself and acts on it, which covers dashboards, portals or anything behind a login. Your vendor portal and internal dashboard are the kind of web tool this route is meant for, alongside the folder and connected apps that Cowork also uses.